MSApps Mac Agent Hygiene reaps stale git worktrees on a Mac that runs Claude Code agents, and the removal comes with conditions. The worktrees that this Claude marketplace plugin reaps are the stale ones that are both clean and already pushed. Reaping them sits alongside clearing regenerable caches as one of the plugin's ways of keeping the disk from filling.